**Setting `matcher` versus omitting it in Claude Agent SDK hooks**

`matcher` is optional on a Claude Agent SDK hook registration, but it should be set to target specific tools whenever possible. A hook is a callback that runs on an agent event, and one registered with no matcher runs for every occurrence of that event. A `PreToolUse` hook without a pattern therefore fires on each tool call request. This Python registration limits your `my_callback` function to the Write and Edit tools, and TypeScript matchers work the same way:

```python
options = ClaudeAgentOptions(
    hooks={"PreToolUse": [HookMatcher(matcher="Write|Edit", hooks=[my_callback])]}
)
```